**Changing `multiagent.type` on a Managed Agents agent**

The `type` inside an agent's `multiagent` block in Claude Managed Agents (beta) cannot be swapped while the rest carries over. A change of type, such as `coordinator` to `multiagent_20261001`, replaces the entire block. Any member missing from the `agents.update()` call takes its default; for instance, an omitted `workflows` ends up enabled on `multiagent_20261001`. Sessions that already exist are unaffected and keep the old block.